**House rules for our Claude Tag Terraform module**

These rules cover every file that uses Anthropic's `anthropic_beta_claude_tag_*` Terraform resources. The resources manage Claude Tag, meaning Claude's settings in Slack, through the Claude Tag API, a beta open only to Claude Enterprise organizations.

**Rule 1: Treat a deleted line as a deleted setting.** One resource is the whole declaration for one Slack channel or workspace. When a setting is absent from the resource, Terraform clears it, and an inherited value takes over. A channel, for example, falls back to the workspace's value. A channel's reply mode is the only exception, because Terraform doesn't clear it when it's omitted.

**Rule 2: Show the lookup result before adding a channel.** Query the Claude Tag API for the channel and paste the outcome into the pull request. An empty result means that a new `anthropic_beta_claude_tag_slack_channel` block can go in as written. If the channel comes back, it's already set up, so import it or spell out each setting that should survive. The first apply clears whatever `settings` omits, and nobody can restore those values.

**Rule 3: Never edit `slack` to point at a different channel.** The `slack` object holds Slack's workspace and channel IDs. Changing it to another channel is a channel replacement. With deletion protection off, the replacement removes the original channel from Claude Tag and deletes its sessions and memory, and it can't be reversed.

**Rule 4: Confirm the spend limit before enabling a new workspace.** Claude Tag carries no monthly limit of its own until someone saves one in claude.ai. A change that turns Claude on in a newly connected Slack workspace states in its description that the author checked the Claude Tag spend limit.